**Q: I only need `open` to work from Claude Code on macOS. Do I really have to enable Apple Events for every sandboxed command?**

You don't. `sandbox.allowAppleEvents` lets all sandboxed commands send Apple Events, the mechanism that `open` and `osascript` depend on. For a single tool, leave that key at `false` and add a pattern such as `open *` to the `excludedCommands` setting. Claude Code then runs the matching command outside the sandbox.

This route has its own risk: once `open` is excluded, it can launch any file or application, and that includes one that Claude wrote itself.